**The `App` class in `@modelcontextprotocol/ext-apps`**

`App` is the class from the `@modelcontextprotocol/ext-apps` SDK that connects an MCP App widget, which Claude renders in an iframe, to its host. It handles the full surface of requests that the host can send, and it is recommended for production. The alternative, a minimal `postMessage` bridge written by hand, silently drops host requests such as `ping`. In TypeScript, a widget creates and connects an instance like this:

```ts
import { App } from "@modelcontextprotocol/ext-apps";

const app = new App({ name: "cart-demo", version: "1.0.0" });
await app.connect();
```